For developers in a Claude Enterprise organization, a custom role can separately control three things: using Claude Code at all, choosing faster model options within it, and finding and fixing security vulnerabilities in code with Claude. Each must be enabled for the organization before a role can grant it. The corresponding capabilities are Claude Code, Fast mode, and Claude Security. Starting a fix in Claude Security also depends on Claude Code cloud sessions being on.